Grace leaves several MCP connections open on her workstation all week: one local server that takes an API key, and two remote servers she signed in to. A teammate asks what sensitive material sits in the background process during that time.

The process is `mcpdod`, the daemon of the MCP Inspector's mcpdo tool (v2). For as long as it runs, it holds the following in memory for each open connection:

- the live MCP connection, plus the child process for a stdio server, which is started with the daemon as its parent;
- the resolved configuration, including stdio `env:` values pulled from the secret store;
- the OAuth tokens in use for HTTP connections.

The daemon also re-reads those OAuth tokens from the store to re-dial a dropped transport. Running `mcpdo daemon stop` closes every connection and ends the process.